**Checking the root element when an MCP App takes up no space**

Suppose an MCP App (an app that Claude renders in an iframe for a Model Context Protocol tool call) can't be seen under its tool call. Look at its root element and confirm that it has either explicit dimensions or content tall enough to give it height. An empty container that hasn't been filled yet can collapse the app, and so can reporting a size with `sendSizeChanged({ width, height: 0 })`. Both situations lead to the same fault, an iframe with zero height.